**Signing in to MCP servers that used the XAA option**

Normal OAuth sign-in through `/mcp` became the method for a group of MCP (Model Context Protocol) servers on December 17, 2026. These were servers that used an experimental sign-in involving `claude mcp xaa`, `--xaa`, `oauth.xaa` and `xaaIdp`, all of which Claude Code 2.1.352 dropped. The removed experiment went by the name `CLAUDE_CODE_ENABLE_XAA`.

```
/mcp
```